**Why a remote host needs its own AWS profile**

Suppose an organization runs Claude Desktop on 3P against Amazon Bedrock with a named AWS profile called `claude-desktop`, and a developer works with Claude Code on a remote machine. Every such host must also define a profile called `claude-desktop`, and any sign-in that the profile needs is done there. The reason is that Claude Code's sign-in takes place on the host, not on the device, in SSH remote sessions.